Priya, a QA analyst, messages her team lead: "The Claude Code install on my Windows PC says `Failed to get manifest`. That's all I've got." The lead cannot help yet, because that phrase names only the stage where things stopped.

The Claude Code Windows install script has three such messages. `Failed to get latest version` refers to the version number, `Failed to get manifest` to the manifest, and `Failed to download binary` to the binary, each fetched from `downloads.claude.ai`. The real cause is printed nearby, and its position depends on the shell. In PowerShell, it follows the first colon in the message. In CMD, it is the `curl` line shown just above the message.

Priya ran the installer in CMD, so she scrolls up one line and sends the lead the curl error.